**Leaders and AI diligence statements**

An AI diligence statement is a transparent account of AI's part in a deliverable, paired with the author's commitment to the final output. Leaders set the tone for whether an organization adopts the practice. A manager who attaches a statement to their own deliverables signals that disclosure is a professional norm and not an admission of weakness. A team lead who shares how AI helped draft a strategy document, and what they changed during review, gives colleagues a concrete model to follow.